**Odd one today. I asked Claude for a reminder in a Cowork task, the time passed, and I got a desktop notification but no reminder in the conversation. Claude had asked me a question earlier that I never answered. Related?**

Yes, that's the cause. In Claude Desktop deployed with an organization's own model provider, a reminder waits if Claude is waiting for you in that conversation when it falls due, for example for an answer to its question. Because you requested this reminder yourself, Claude Desktop showed a notification. Respond to Claude in that conversation and the reminder comes afterward. Be careful about tidying up first: if you archive the task or thread before then, Claude Desktop turns the reminder off.